**Could someone share a working curl command for fetching our Claude Code managed settings configuration?**

This one calls the Get Claude Code Managed Settings Configuration endpoint:

```bash
curl https://api.anthropic.com/v1/organizations/claude_code/managed_settings/configuration \
    -H 'anthropic-version: 2026-10-21' \
    -H 'anthropic-beta: ce-claude-code-managed-settings-2026-10-06' \
    -H "Authorization: Bearer $ANTHROPIC_API_KEY"
```

Set `ANTHROPIC_API_KEY` to an organization-level Admin API key that has the `read:claude_code_managed_settings` scope. Leave the `anthropic-beta` line in place, since a request without it returns `404`, as does one from an organization not enabled for the beta. The Claude Code Managed Settings API is in beta and works for Claude Enterprise organizations only. The response gives you the managed settings mode and the RBAC Group order.